`retry-after` is the response header that tells the Anthropic PHP SDK how long to pause before it repeats a failed Claude API request. When the header supplies a wait, the SDK delays the next attempt for that long. Otherwise the SDK falls back on a short exponential backoff, meaning a brief delay that grows from one retry to the next. By default these pauses occur up to two times per request, since the SDK makes at most two retries.